# Troubleshooting `RemoteTrigger`, `PushNotification` and `REPL` in a TypeScript Agent SDK session

**Symptom: the `RemoteTrigger` tool is not in the session.**
This Claude Code tool backs `/schedule` and manages cloud scheduled tasks (once called routines), meaning cloud-hosted Claude Code runs that are scheduled or triggered. Check three conditions in turn:

1. The session has to be authenticated with a claude.ai account, and that account's plan must have cloud scheduled tasks enabled.
2. The organization's `allow_remote_sessions` policy must not be off. When it is, the tool is absent.
3. On Claude Code v2.1.227 or later, ask whether an Owner turned off scheduled tasks for the organization, which also removes the tool.

**Symptom: push notifications aren't delivered.**
The `PushNotification` tool sends the user a proactive notification through infrastructure that Anthropic hosts. That infrastructure isn't accessible from Amazon Bedrock, Claude Platform on AWS, Google Cloud's Agent Platform or Microsoft Foundry, so confirm which provider the session uses.

**Symptom: a notification arrives with its ending missing.**
Mobile operating systems truncate long text. Keep `message` below 200 characters, as in this input, where `status` is optional and `"proactive"` is its only value:

```typescript
const input = { message: "Nightly tests finished with 2 failures.", status: "proactive" };
```

**Symptom: older notes about `REPL` don't match the present tool.**
Two tools have carried this name. The present `REPL` tool executes the JavaScript that Claude writes in Code Mode. An earlier, experimental tool was also called `REPL`, and through Claude Code v2.1.274 it was switched on by setting `CLAUDE_CODE_REPL=1` in the Agent SDK's `env` option. Notes that mention that variable describe the experimental tool.